The `base_url` of an existing profile in the Claude API's `ant` CLI stays at whatever its first login used, so reset it after a privileged login. If `ANTHROPIC_BASE_URL` names a proxy or gateway, also pass `--base-url` at login and start every command on that profile with `env -u ANTHROPIC_BASE_URL`, which keeps the privileged token from reaching the proxy. The `--admin` flag needs `ant` 1.39.0 or later.

```sh
ant auth login --profile admin --admin --base-url https://api.anthropic.com
ant profile set base_url https://api.anthropic.com --profile admin
env -u ANTHROPIC_BASE_URL ant --profile admin models list
```